A materials scientist has started keeping his Claude Science work in the new version of projects in Claude, which is in beta. He wants to read through the code Claude ran and have Claude check its work, and he is hunting for the controls he knows from ordinary chats.

In the new version of projects (beta), both are reached from the thread's menu. He opens that menu, selects **Claude Science** (or **More**), then selects **Notebook** or **Review**.

**Notebook** shows the code that Claude ran with Claude Science step by step, with its results and figures, though code can't be edited or run there. **Review** has Claude check its work. Claude can make mistakes, so he should still check results himself.